**Q: My reasoning: the Messages API works with every Claude model, and the Messages API is eligible for zero data retention, so every model gets identical treatment there. Anything wrong with that?**

The conclusion doesn't follow, because availability and data handling are stated separately. On availability you are right: the Messages API has the status "Available" for all models. Zero data retention (ZDR) eligibility is stated with an exception, since restrictions apply to Covered Models. Being able to call a model through `/v1/messages` therefore tells you nothing about whether that model falls under those restrictions. Check whether your chosen model is a Covered Model, and if it is, read what the restrictions are.